**Deleting works for most plugins in our Claude Enterprise org, but the ones synced from our Git repo return 400. What decides this?**

The marketplace type does. In the Claude Enterprise Plugins API, `DELETE /v1/organizations/plugins/{plugin_id}` rejects a plugin in a marketplace synchronized from Git with `400`. Remove it from the repository, or remove the marketplace in claude.ai.

Any plugin in a `manual` marketplace can be deleted, including one a member owns, even after that member has left the organization. Deleting an organization-owned plugin also removes its installation settings. Deleting a member-owned plugin withdraws its shares, and the owner loses it too. The delete is permanent and requires the `write:plugins` scope.